A platform engineer has a spreadsheet of 40 API routes on the same host as his company's token service, and he intends to enter them all so that Claude can use them from Slack. Several end in a slash, and one is `/oauth2/clients`, while tokens come from `https://auth.example.com/oauth2/token`.

In Claude Tag's federated agent access, these routes belong in **Allowed API paths** of the authorization server connection. That list is needed only when an allowed host covers the token endpoint's host, as it does here. It holds 1 to 32 paths. Each path starts with `/`, doesn't end with `/`, has at most 256 characters, and doesn't overlap the token endpoint's folder.

He therefore cuts the list to 32 paths or fewer, removes the trailing slashes, and drops `/oauth2/clients`, which falls inside the `/oauth2` folder.